**Who holds what when a turn pauses on a message thread? I can't tell which state lives on Anthropic's side and which is mine.**

The split under Resumable Messages (beta) is simple: the message thread stores the complete blocks that Claude has produced, and your application keeps the resumption token, the value that continues the paused turn.

The two have different lifetimes. A thread's server storage expires long before the token does, so you can end up with a valid token and no stored thread behind it. Keep your own copy of the conversation and of the complete blocks as well. With that copy, the same token can still resume the turn in a request that carries the full conversation.